Text such as "Check the support runbooks before you answer a customer question." is guidance for Claude that a Claude Tag Bundle, a named set of access for Claude in Slack, can carry. The beta Claude Tag API, open to Claude Enterprise organizations only, returns it in the `instructions` field. A name such as "Support tools" appears in `display_name`. The remaining fields of the Bundle object are `id`, `description`, `created_at`, `updated_at`, and `type` with the value `"bundle"`.